**IDs that Claude Code's region prefix leaves untouched on Amazon Bedrock**

The preferred region prefix, derived from your AWS region or set with `ANTHROPIC_BEDROCK_REGION_PREFIX`, doesn't alter everything. Claude Code doesn't rewrite Amazon Bedrock inference profile IDs or ARNs that you configure yourself. It also leaves alone the values in `modelOverrides`, the setting that maps individual model versions to inference profile ARNs. Anthropic-format model IDs, such as `claude-opus-4-7`, are handled differently: they resolve through the same mapping as the `/model` picker.